**`/mcp` sign-in notice in Claude Code 2.1.359**

`/mcp` is the Claude Code command that shows MCP (Model Context Protocol) servers. Version 2.1.359, released January 5, 2027, improved it to cover a specific case: a server that is connected but needs a sign-in before it lists its tools. In that situation, `/mcp` says that the sign-in is needed.